**Annotated run: one Claude Managed Agents session from upload to tool result (TypeScript)**

This program mounts a CSV of repository names and answers the agent's requests for `gh` output. The agent declares a custom tool (one that your process executes) named `gh_cli`, and `runGh` is your own function that runs `gh` on the host.

```ts
const uploaded = await client.beta.files.upload({ file })
const session = await client.beta.sessions.create({
  /* ... */
  resources: [{ type: 'file', file_id: uploaded.id, mount_path: '/data.csv' }], // (1)
})

const stream = await client.beta.sessions.events.stream(session.id) // (2)
await client.beta.sessions.events.send(session.id, {
  events: [{ type: 'user.message', content: [{ type: 'text', text: 'Check the repos in /data.csv' }] }],
})

for await (const event of stream) {
  if (event.type === 'agent.custom_tool_use' && event.name === 'gh_cli'
      && event.evaluated_permission === 'allow') { // (3)
    const result = await runGh(event.input)
    await client.beta.sessions.events.send(session.id, {
      events: [{
        type: 'user.custom_tool_result',
        custom_tool_use_id: event.id, // (4)
        content: [{ type: 'text', text: JSON.stringify(result) }],
      }],
    })
  }
}
```

**(1)** The path begins with `/` because `mount_path` must be absolute. Creating the session also copies the file, so `session.resources[0].file_id` will not equal `uploaded.id`. The copy belongs to the session and is garbage-collected with it.

**(2)** The event stream is opened ahead of the kickoff `user.message`. Swapping the two calls lets the agent start emitting events while no consumer is attached, and those first events are missed.

**(3)** Only a call evaluated as `allow` goes straight to execution. The values `ask` and `deny` are outside this branch and require their own handling, which this run leaves out.

**(4)** The result names the call that it answers by repeating the `id` of the `agent.custom_tool_use` event. The output travels in `content`, serialized into a text block.